`BetaClaudeTagBundleCredential` is the object in the beta Claude API that represents a Claude Tag Bundle credential, and it is what the Update Bundle Credential endpoint returns. It stands for a secret that a Bundle holds for an outside service. When a session sends requests to that service, Claude Tag adds the credential to them. The session itself is not given the secret.